Tom manages a small architecture studio and has found two Claude add-ons that do similar work. One appears in Anthropic's directory, and the other came as a link in a forum post. He wants to know whether anyone has looked at either before he adds it.

Both are plugins, which are packages of skills, MCP connectors, commands and agents. A plugin submitted to Anthropic's directory is checked by Anthropic before it is listed, and every version gets automated validation and a security scan. Those checks don't cover a plugin added from a marketplace URL or uploaded by the user, so Tom should add the forum one only if he trusts its source.

The difference matters because a plugin's connectors reach outside services with the account he connects, and some parts, such as agents, hooks and local connectors, run code.